**Q: When I list memory stores through Terraform, how do I tell which ones I made, or get only those?**

The Anthropic Terraform provider's `anthropic_beta_bedrock_memory_stores` data source uses the name `created_by_me` in two places. As an optional Boolean argument, setting it to true returns only memory stores that the caller created. It defaults to false.

```hcl
data "anthropic_beta_bedrock_memory_stores" "mine" {
  created_by_me = true
}
```

Separately, each entry in the `items` list carries a read-only Boolean that is also called `created_by_me`. It is true when the caller that made the list request created that store, and false otherwise. Set the argument when you want only your own stores, or leave it at false and read the per-item attribute to see which of the returned stores are yours.